Slides full of general claims have left Tobias, a freelance developer, unconvinced; he would rather watch code being written and see numbers before changing how he works. The Anthropic and Lovable on-demand webinar "Building for production ready use-cases: How Lovable scales with Claude" is built around that kind of evidence. It uses live coding demonstrations together with detailed insights on customer usage and adoption. Through those two formats, Anthropic's page says, viewers see concrete performance benchmarks, meaning measurements of how well something performs, and learn actionable strategies for implementing Claude in their own development workflows. For Tobias, the demonstrations show the coding itself, while the usage and adoption material comes from real customers. Lovable, the company featured, is an app development platform that implemented Claude in production for its users.